**Q: I have a few hundred charge codes. Please tell me I don't have to click them into Claude one at a time.**

You don't. When an Owner creates a project tag (a beta feature on Claude Enterprise plans) with "Predefined values only," the list goes under Values in one of two ways: enter one value per line, or add a CSV file with a single column whose header is `value`.

```
value
CC-1042
```

Each further code goes on its own row. When new codes come along, open the tag on the Project tags page and click "Add values" or "Import CSV." All users in the organization can see these values, so leave sensitive information out.